Some prompts steer the output format by appending an assistant message with the first few characters of the desired reply, such as an opening brace. On Claude Sonnet 5.6, a Messages API request built that way can fail with a 400 error, because the `messages` list (called `Messages` in C# and Go) must not finish with such an assistant turn. The technique is called prefill, and Claude Sonnet 5.6 does not allow it.